**Q: While I was showing Claude a task, I kept interrupting with things like "no, not those ones." Am I right that those interruptions are useful when the Small Business plugin's `build-agent` skill turns the task into a skill?**

Yes. The capture guide in the `build-agent` skill of Anthropic's Small Business plugin calls an owner's corrections "the most valuable part" of a task walked through in conversation. Its reasoning is that corrections encode rules the owner would never have thought to state, because to the owner those rules are obvious. The guide illustrates this with "No, skip anything under USD 50", which it describes as a business rule that would not have surfaced in any interview. Claude is told to collect every place where the owner said "no, actually".